A public channel in Claude Tag lets other people build on work you started with Claude. A colleague who sees the thread can supply context you did not have, correct a detail, or carry the task on while you are away. Claude reads every one of those replies. A DM cannot offer this.